Handling for `stop_reason: "refusal"` may be missing from code built on Claude Mythos 5, since that model, which followed the invitation-only `claude-mythos-preview`, had no safety classifiers and never returns the value. The gap matters after an upgrade. Safeguards that vary with the organization's access program are active on the next release, Claude Mythos 5.1, so a client for `claude-mythos-5-1` needs a branch for refusals.